Late in a tuning project, an insurance-claims triage tool on the Claude API still misses its response-time target. Caching and streaming are in place, and the prompt and answers are already lean. The remaining options all cost something, and the lead engineer has to tell management what.

These options are the tradeoff levers: fast mode, effort, model choice, turning thinking off, and limits on the longest task. Each buys seconds with something else, which may be dollars, capability or answers. That price is why they come last in the default testing order, after request and display settings and after loop and output changes.

The engineer's proposal should therefore list, for each tradeoff, what is given up beside the time gained, and should rest on an eval of real triage cases. Tradeoffs need that eval just as the other two kinds of lever do.